**Sign-in, provisioning, and routing in Claude for Government**

A tenant administrator troubleshooting a user who is unable to sign in to Claude for Government looks in the same place used for the agency's sign-in setup. That place also holds the single sign-on connection, the SCIM provisioning token, and the routing rules that sort users into organizations. It is the Identity and access page of the tenant admin portal.